A bakery chain's owner wants a chart of daily sales by shop. So far the developer has been inserting the sales export into the prompt as one long string, which gives Claude the rows only as text to read. When the goal is to analyze a dataset, Claude Platform has a different path: upload the data through the Files API for the code execution tool, and reference it with a `container_upload` content block in the Messages API request.

```json
{
  "type": "container_upload",
  "file_id": "file_011CNha8iCJcU1wXNR6q4V8w"
}
```

Here `file_id` is the `id` from the upload response. The `container_upload` block is the one intended for data analysis and visualization, while a `document` block or pasted text suits text analysis. Files that the code execution tool creates, such as the sales chart, can afterward be downloaded through the Files API. The uploaded sales data itself cannot be downloaded.